Rapid7 Bulk Export, a plugin for exporting and analyzing Rapid7 InsightVM vulnerability data via SQL queries, names three supported capabilities in its Claude marketplace listing. According to that listing, the plugin supports export reuse, EPSS-based prioritization, and cross-cloud vulnerability tracking. The listing gives these alongside its account of fetching vulnerability and asset data and loading it into a local DuckDB database.